**Q: Should I book a maintenance window to restart the proxy when we replace the self-issued TLS certificate on our Claude Enterprise MCP tunnel? And is expiry the only trigger for doing it?**

You don't need a restart. When you renew your own server certificate, the tunnel's proxy loads the new one by itself.

Expiry is one of two reasons to renew. The other is adding a hostname, which calls for a newly issued certificate.

Put the expiry date on someone's calendar, because no job renews a server certificate that you issued. If the date passes with the old certificate still in place, requests through the tunnel fail.